**Quality assurance (ICH E6 Section 1.46)**

Quality assurance (QA) is defined in ICH E6 Section 1.46 as "All those planned and systematic actions that are established to ensure that the trial is performed and the data are generated, documented (recorded), and reported in compliance with ICH GCP and the applicable regulatory requirement(s)." ICH is the International Conference on Harmonisation, and GCP is Good Clinical Practice. The protocol template bundled with the clinical-trial-protocol skill in Anthropic's anthropics/healthcare GitHub repository cites this definition in a footnote.